A forecast that looks wrong, weeks after the fact, is usually how a business owner discovers that a HubSpot deal was duplicated. The damage also includes activity history divided between two records and muddled reporting, and sorting it all out is very difficult. This account of why duplicate deals matter appears in the gotchas reference of Anthropic's `crm-autopilot` skill, which ships in the small-business plugin of the anthropics/knowledge-work-plugins repository.